**Q: I upgrade Claude Code with Homebrew pretty often. Does each upgrade delete the previous version, or is it all piling up on my disk?**

The old versions can pile up, because Homebrew keeps them on disk after upgrades. Running `brew upgrade claude-code` or `brew upgrade claude-code@latest`, whichever matches the cask (Homebrew package) that you installed, gives you the new Claude Code release while earlier ones continue to occupy space. To reclaim that disk space, run Homebrew's cleanup command periodically:

```bash
brew cleanup
```

A convenient time to run it is after you have upgraded Claude Code a few times.